**Offering a tool only while its backend is available**

A database tool is useful only while the database is connected. With the Anthropic TypeScript SDK's beta tool runner, you can start without it, then attach or drop it while iterating over messages. You must pass `betas: ['inline-tools-2026-09-15']` yourself, since the runner never sets that beta automatically. The methods that make the change are `BetaToolRunner.addTools()` and `BetaToolRunner.removeTools()`.

```ts
const runner = anthropic.beta.messages.toolRunner({
  model: 'claude-sonnet-5-6',
  max_tokens: 1000,
  betas: ['inline-tools-2026-09-15'], // required
  messages: [{ role: 'user', content: 'Which orders are still open?' }],
  tools: [readFileTool],
});

for await (const message of runner) {
  if (database.justConnected()) runner.addTools(queryDatabaseTool);
  if (database.justDisconnected()) runner.removeTools(queryDatabaseTool);
}
```